Mei is moving an assistant's configuration over to AWS for a publishing house. She knows online lookups won't be available there, so she left those entries in place and simply switched them off. Her request is rejected anyway, and she can't see why.

The cause is a rule in the beta Claude Managed Agents API for Amazon Bedrock. Bedrock does not support the `web_fetch` and `web_search` tools, and a request fails with a 400 error if a `configs` entry of an `agent_toolset_20260401` tool names either of them. Setting `enabled: false` on the entry does not avoid the error; naming the tool is enough to trigger it.

Mei fixes the request by deleting every `configs` entry that names `web_fetch` or `web_search` from the agent toolset, rather than disabling them.